Text or files that Claude did generate can still come back from detection with nothing found. One example is output created by a Claude model before marking support was added to that model. The same can happen when a passage is too short for a reliable signal, when text is mixed into other writing, or when re-saving or a screenshot removes file metadata. This is a stated limitation of Claude's machine-readable marks: lack of a detected mark doesn't mean the content wasn't AI-generated or processed.